**Lyft customer support before and after Claude: a comparison**

Anthropic's case study of Lyft contrasts the company's support operation in 2023 with the one it runs now that Claude powers its AI assistant for riders and drivers.

**Waiting**
- *Before:* With contacts to support at an all-time high in 2023, riders and drivers waited 30 to 40 minutes to reach an agent.
- *After:* The case study says that what once took a 5-to-10-minute wait plus extended back-and-forth now happens in seconds.

**The conversation**
- *Before:* The experience felt robotic. Customers moved through rigid workflows and received copy-pasted responses that did not address their actual situations.
- *After:* The assistant greets each customer by name and investigates that person's specific situation.

**The agents' position**
- *Before:* In some instances an agent juggled three or four customers simultaneously. Agents tried to respond and close chats quickly, had no time to actually understand the issue, and Lyft was beginning to see signs of burnout.
- *After:* Agents can focus on complex issues that require human care and empathy.

**Measured change**
The case study reports that resolution time in Lyft's customer support dropped by over 87% with Claude and that decision-making accuracy rose by over 30%. The 30-to-40-minute figure describes the time to connect with an agent in 2023, while the 87% figure describes the reduction in time to resolve an issue.